**Getting more than 20 environments in one response**

Twenty environments is the most that the Claude API's beta List Environments endpoint returns when a request to `GET /v1/environments` says nothing about size. A caller can lower that cap as far as 1 or raise it as high as 1000. The number is a maximum, so a response can hold fewer environments than requested. The optional query parameter that controls it is `limit`.

```
GET /v1/environments?limit=1000
```